# Starting browser actions while Claude is still responding

A concert-ticket concierge shows customers a live view of the browser that Claude is using. The developer notices the view sits still until each response finishes, and she'd like actions to begin sooner.

Early start does this with the beta browser toolset. On the tool runner, the SDK helper that runs the agentic loop, set `stream=True` together with `run_tools_eagerly=True` in Python, or `stream: true` with `runToolsEagerly: true` in TypeScript. A call can then begin before the response ends.

```typescript
const runner = client.beta.messages.toolRunner({
  model: "claude-opus-5-6",
  max_tokens: 1024,
  tools: [browser],
  messages: [{ role: "user", content: "Open example.com" }],
  stream: true,
  runToolsEagerly: true
});
for await (const stream of runner) {
  console.log(await stream.finalMessage());
}
```

`browser` is an instance of her `BetaAbstractBrowserToolset20260801` subclass. With streaming on, the runner yields streams. Python code loops with `for stream in runner:` over `client.beta.messages.tool_runner(...)` and reads each one using `stream.get_final_message()`.